Can one key read Claude Academy course records for two organizations, or can an older key be extended to read them? The answer is no on both counts. An Enterprise Admin API key sees enrollments solely from the organization where it was created. The permission involved, the `read:academy` scope, also can't be added later, which means a new key is required. Claude Academy is Anthropic's course site, and its enrollments endpoint is for Claude Enterprise organizations that don't have HIPAA readiness enabled.